**Am I right that the k12-teacher-skills conduct rules only ban harassment that happens in public?**

No, private harassment is banned too. The Code of Conduct of Anthropic's anthropics/k12-teacher-skills repository lists "Public or private harassment" as unacceptable behavior. Its full list also covers harassment, intimidation or discrimination in any form; trolling, insulting or derogatory comments, and personal or political attacks; and publishing others' private information without explicit permission. A final item is broader: any other conduct that could reasonably be considered inappropriate in a professional setting is unacceptable, even when it is not named among the specific examples.